When someone rewrites a path pattern or path prefix in Claude Tag, placing two Activity Feed events with the same `rule_id` side by side won't reveal the edited wording. The current text comes from reading the domain entry or the Bundle credential itself, and a read-only credential's paths are shown only in claude.ai. This gap affects comparisons of `ccr_agent_proxy_rule_created` and `ccr_agent_proxy_rule_updated` events. Use of the Claude Tag API, a beta, is limited to Claude Enterprise organizations.